The administrator of a library's chat assistant finds the logs full of entries for routine events, such as a patron asking about a title the catalog doesn't hold. Real bugs get buried. The tool behind it raises `ValueError` whenever a book is missing.

The Anthropic Python SDK logs every plain exception that a tool raises, besides sending its `repr()` to the model as a text error. A `ToolError` is treated differently: it represents an intentional error response, so it goes to the model without being logged. Switching the expected case in the `@beta_tool` function quiets the log (`catalog` is the library's own object):

```py
from anthropic import beta_tool
from anthropic.lib.tools import ToolError

@beta_tool
def find_book(title: str) -> str:
    """Find a book in the catalog."""
    if title not in catalog:
        raise ToolError(f"Not in catalog: {title}")
    return catalog[title]
```

Unexpected plain exceptions still get logged. Because `ToolError` leaves no log entry, anyone searching the logs for missing-title errors will no longer find them there.